**Q: I assume `state/ledger.jsonl` in the openshell-policy quickstart logs everything my agent did, tool calls included. Correct?**

No, tool calls are not recorded there. In the openshell-policy quickstart of anthropics/claude-quickstarts, which governs the network access of Claude Managed Agents sessions running in NVIDIA OpenShell sandboxes, `make status` and `state/ledger.jsonl` show every decision, grant, promotion, shrink and stop. (A promotion adds used grants to an agent's starting policy, and a shrink removes unused ones.) The directory `state/denied/` holds the connections that OpenShell refused, up to 5 MB a session. Tool calls are in the session's own event stream. To line them up with the policy records, join that stream to these files by session id.